A coworking-space operator starts linking its Claude organization to a member-support bot, gets pulled into a meeting, and clicks the button again half an hour later. The bot's developer had cached the approval URL from the first click to save a network call. That cache has to go. In Linked billing, part of the Claude Platform OAuth beta, the approval URL contains a `request_uri`, the reference that `auth.claude.com` returns for a pushed authorization request from the app's back end. A `request_uri` works once and expires after 10 minutes. The operator's cached one is past its lifetime, and even a fresh one couldn't serve a second approval. The fix is to send a new pushed authorization request to `https://auth.claude.com/v1/oauth/par` each time the button is clicked, then redirect to `https://auth.claude.com/oauth/authorize` with the `client_id` and the new `request_uri`.